**I've used the MCP Inspector for basic tool calls for a while. Are there worked how-tos for more involved setups, like containers or reusing my existing client's server config?**

Yes, both are covered. The MCP Inspector (`@modelcontextprotocol/inspector`) has documented recipes that include importing client configs, reviewing MCP Apps, using Docker, and network hosting. MCP Apps is one of the official extensions that the Inspector supports, and it is rendered in the web client. If you follow the Docker route, remember that containers with a mounted volume are among the environments without an OS keychain. There, OAuth tokens, OAuth client secrets, and stdio `env:` values are saved to `~/.mcp-inspector/secrets.json`, unencrypted unless you supply a key.